Tool results sent to Claude on Amazon Bedrock answer a request that Claude made earlier, so that request has to appear in the history ahead of them. Claude's first reply, an assistant message made up of a text part and a `toolUse` part, therefore goes into the message list before the user message carrying the results. Skipping it would leave the conversation incomplete. The Claude Academy Bedrock course handles this step in Python with its `add_assistant_message()` helper.